The Claude Cookbooks are a collection of code and guides kept in the GitHub repository anthropics/claude-cookbooks. They are designed to help developers build with Claude. What they offer is copy-able code snippets, which a developer can take and integrate into a project of their own. The repository's README introduces the collection and indexes its contents in a table of recipes.